A workflow bot at a property-management company closes a ticket as soon as its request to remove a claude.ai chat comes back. The developer wants firmer evidence than "the call returned something" before marking the job done.

Each successful delete in the Compliance API, available to Claude Enterprise organizations, returns a small confirmation envelope. It holds an `id` and a `type` discriminator, a field that says what kind of result this is. Delete chat returns:

```json
{
  "id": "claude_chat_01H5CWunD7RpVJ5bHa8RCkja",
  "type": "claude_chat_deleted"
}
```

The bot should check `type` before treating the delete as confirmed, and for a chat the expected value is `claude_chat_deleted`. The exact values for Delete file, Delete project document and Delete project appear in the response schema on each endpoint's API reference page.